# Division of labor: harness code and prompt text for a Claude Fable 5 agent

The harness is the application code around the model. Several patterns for long Claude Fable 5 runs have one part in the harness and another in the prompt.

| Concern | Harness | Prompt |
|---|---|---|
| Verbatim messages | Defines `send_to_user`, renders its input, acknowledges | Says when to call the tool |
| Context budget | Avoids showing token counts | Reassures if counts must appear |
| Memory | Provides a place for notes | Sets upkeep rules |

**Verbatim messages.** The `send_to_user` tool shows the user exact text without ending the turn. Its schema has a single required string:

```json
"input_schema": {
  "type": "object",
  "properties": {
    "message": {
      "type": "string",
      "description": "The content to display to the user."
    }
  },
  "required": ["message"]
}
```

On each call, the harness displays that input directly in the UI and sends back a simple acknowledgement as the tool result. A system prompt instruction is also needed, because Claude Fable 5 rarely calls the tool without one.

**Context budget.** In very long sessions, Claude Fable 5 occasionally trims its work, suggests a new session, or offers to summarize and hand off. A remaining-token countdown visible to the model is the most common trigger, so the preferred fix is to leave it out. When the harness has to show counts, add:

```text
You have ample context remaining. Do not stop, summarize, or suggest a new session on account of context limits. Continue the work.
```

**Memory.** Storage can be as simple as a Markdown file. Three prompt rules keep it clean: skip anything the repo or chat history already records, update an existing note instead of duplicating it, and delete notes that turn out to be wrong.